**Sizing the outage window for token refresh**

*SRE here, writing a runbook. How long can the token endpoint be unreachable before our federated Claude API client throws?*

The answer depends on where the cached token is in its life. The Anthropic SDK refreshes a Workload Identity Federation token on a two-tier schedule.

At 120 seconds before expiry, the advisory refresh attempts a new exchange. An unreachable token endpoint is tolerated here: the SDK keeps serving the cached token, which stays valid for roughly 90 more seconds. At 30 seconds before expiry, the refresh becomes mandatory. A failed exchange at that point results in an error, because the cached token is too close to expiry to be safe.

For the runbook, note that the error arrives at the 30-second mark, ahead of the token's actual expiry.